A new contributor on a small integrations team has been asked to build a Zoom feature in JavaScript, and she wants one short place that lists the docs, the package's parts and working samples before she opens her editor. The partner-built Zoom plugin in the GitHub repository anthropics/knowledge-work-plugins has such a file: the Rivet Reference Map. It is a reference file of the plugin's rivet-sdk skill, stored at `partner-built/zoom-plugin/skills/rivet-sdk/references/rivet-reference-map.md`.

The map covers Zoom's Rivet JavaScript package, `@zoom/rivet`, in four parts: canonical documentation, the modules in the TypeDoc index, key API shapes, and sample repositories for validation. This fits the purpose of the Zoom plugin, a Claude plugin for planning, building and debugging Zoom integrations, which routes users to the right Zoom references without making them read the whole doc tree first.